A production driver for Claude's browser toolset needs most of the items a minimal example skips, its README says. Those items include taking screenshots, scrolling, typing, form input, find, tabs, uploads and downloads, reading the console and network, and running JavaScript. Modifier keys on clicks and multiple tabs are absent too, as is cleanup after Ctrl-C, so the TypeScript version leaves its temporary profile directory on disk. The example in question is the driver of the Browser Toolset Quickstart in anthropics/claude-quickstarts.